A developer who knows `anthropic_beta_agent` from the Claude API and now targets Amazon Bedrock needs different type names. The beta Anthropic Terraform provider gives Managed Agents on Amazon Bedrock dedicated types for agents, memory stores and memories, and a provider block set to `platform = "bedrock"` should be used with the Bedrock types only. Each name adds `bedrock` after the `beta` part: `anthropic_beta_bedrock_agent` for agents, `anthropic_beta_bedrock_memory_store` for memory stores and `anthropic_beta_bedrock_memory` for memories.